**Our router sends some requests to Haiku, some to Sonnet and some to Opus. Will I need a fallback branch for models that can't do memory?**

You can skip that branch. The Claude memory tool, which lets Claude store information in files and retrieve it across conversations, has the status Available on the Messages API for all models. The supported list includes `claude-haiku-4-5-20251001`, `claude-haiku-5-5`, `claude-sonnet-4-6`, `claude-sonnet-5-6`, `claude-opus-4-8` and `claude-opus-5-6`, along with Fable and Mythos models such as `claude-fable-5-2` and `claude-mythos-5-2`. Whichever model the router selects, your application runs the requested file operations. The model does matter for zero data retention, where restrictions apply to Covered Models.